Four valuation tabs from Task 3 yield six charts. The Valuation Summary tab supplies the mandatory football field (chart_32) and the price target scenarios (chart_33), with calculation from scenarios allowed as an alternative for the latter. Comparable Companies supplies the trading comps scatter (chart_30) and peer multiples (chart_31). The discounted cash flow (DCF) tab's Enterprise Value components supply the waterfall (chart_29), and Sensitivity Analysis supplies the mandatory DCF sensitivity chart (chart_28). Task 4 of the initiating-coverage skill in Anthropic's `anthropics/financial-services` repository lays out this mapping.